**Our team already keeps custom skills in our organization's library. Can an agent I build in the Claude Console use those, or does the builder only offer Anthropic's?**

It offers both. Skills are one of the fields of an agent definition in the Claude Console agent builder for Claude Managed Agents, which is in beta. From that field you can attach Anthropic skills or custom skills from your organization's library, so your team's skills can go on the agent while you configure it visually. The Skills field is separate from the Tools field, which covers the pre-built agent toolset and MCP tools. The remaining fields that the builder walks you through are the MCP servers and the model with its system prompt.